**Seeding test fixtures with made-up thinking blocks**

*For integration tests against the Claude API, I typed out some thinking blocks. Leaving out `signature` failed, and an empty string failed with a different message. What placeholder works?*

None does, since a thinking block can't be written by hand. You met two separate 400 errors. A block that has no signature gets the first, and a signature that was cut short, changed, or sent empty gets the second:

```text
messages.{i}.content.{j}.thinking.signature: Field required
messages.{i}.content.{j}: Invalid `signature` in `thinking` block
```

Capture a real response and send back the block that it contained, with the whole signature stored. A returned block with no thinking text is still valid as long as it carries its signature.